Microsoft's privacy policy is the one to read for data that is shared when Claude returns images from a search. Google's policy covers a different feature, Claude's maps and weather content, so an administrator of a Team or Enterprise plan has a separate provider to consider for pictures. The service that supplies those image results is Bing Image Search.